The same clinical finding can be a structured field at one hospital and free text inside a clinical note at another. Anthropic's article "How Carta Healthcare gets AI to reason like a clinical abstractor" gives this inconsistency as the reason traditional automation has not closed the gap in preparing patient records for clinical registries. Mistakes in that work yield flawed quality data, which undermines the registry itself. The tools that the article says cope with predictable documentation but not with this variation are rules-based systems and NLP (natural language processing).